**`/code-review` in Claude Code**

`/code-review` checks the current diff for correctness bugs, and `/review` is an alias for it. Adding `--fix` lets it apply its findings. Passing a PR number makes it review that pull request instead of the current diff. The `ultra` argument runs a multi-agent review in the cloud.

```
/code-review
/code-review --fix
/code-review high 1234
/code-review ultra
```

The third line reviews pull request 1234.